Kenji, a coding bootcamp instructor, opened a chat with his AI assistant and asked how to teach "the framework" using "the loops method". The reply was generic and seemed to describe something else entirely.

He had skipped the preparation for "Mapping Your Teaching Context", the Lesson 1 exercise in Claude Academy's course on teaching AI Fluency. Two things are shared with the AI before the exercise begins. The first is the fluency summary attached to the lesson, which lets the AI understand which Framework is meant, namely the AI Fluency Framework. The second is the video transcripts from the Lesson 1 resources, which let the AI understand the four teaching approaches: linear, non-linear, focused and two-loops. With both shared, in Claude or another assistant, Kenji opens by explaining that he is an educator preparing to teach the AI Fluency Framework.